**I'm logged in to the second machine we added to our Docker Compose MCP tunnel (Claude Enterprise). Setup is the same container everywhere, so it's fine to run it here, right?**

No. With Docker Compose, setup belongs on the first host only. Run on an added host, it can add a second certificate authority (CA) to the tunnel and replace that host's certificate.

An added host uses its first host's CA. Unless you use your own server certificate, it gets its certificate by copying it from the first host. Switch to the first host, go to the install's deployment directory, and run setup there. If yours is a research preview tunnel, these instructions hold only on release 3.0.0 or later.